**Does the stream call take my prompt?**

*I tried to work out where the message goes in `events.stream(...)` for Claude Managed Agents. Isn't it one call that sends and streams?*

They're two calls. In the Python SDK for Claude Managed Agents (beta), you give `stream` the session ID, and the message travels through `send` as a `user.message` event. Open the stream first, send inside it, and then read:

```python
with client.beta.sessions.events.stream(session.id) as stream:
    client.beta.sessions.events.send(
        session.id,
        events=[
            {
                "type": "user.message",
                "content": [
                    {"type": "text", "text": "Write a script that sorts a list of names"},
                ],
            },
        ],
    )

    for event in stream:
        print(event.type)
        if event.type == "session.status_idle":
            break
```

Here `session` is a session you already created. The `for` loop receives events as they arrive, and `session.status_idle` signals that the agent has nothing more to do.